Before deploying a Claude integration in another AWS region, find out how your service defines availability. For Amazon Bedrock, whether you call `bedrock-mantle` or `bedrock-runtime`, consult the Amazon Bedrock regions page that AWS publishes at https://docs.aws.amazon.com/bedrock/latest/userguide/bedrock-regions.html. The service whose availability is stated simply as all AWS commercial regions is Claude Platform on AWS.